Letting users "research, monitor, and act with confidence" is the goal stated in one Claude marketplace listing on claude.com. To get there, the listing claims, three things (real-time data, deep analytics and portfolio visibility) are combined with bank-level account security, and together they amount to institutional-grade market intelligence. The claim comes from the Webull listing, which attributes it to Webull MCP.